The `name` of an `anthropic_beta_memory_store` (the Anthropic Terraform provider's resource for a container of agent memories) is the basis for the store's directory under `/mnt/memory/` in a session. The name is lowercased, and every run of characters other than ASCII letters and digits becomes one hyphen. Under that rule, `Team Runbooks` turns into `team-runbooks`. For the exact path, read `mount_path` on the session's memory store resource.